**A conversation about where `agents.create` goes**

A new engineer, Priya, was pairing with Tom on a Ruby web app that uses Claude Managed Agents through the `anthropic` gem.

**Priya:** A session can't start unless its agent already exists. So my controller calls `client.beta.agents.create` and then `client.beta.sessions.create`. Is that right?

**Tom:** The order is right, because the agent always comes first. The placement is wrong. Agents are persistent. You create one once, store the ID that comes back, and pass that ID to each session afterwards. `agents.create` should not run in the request path.

**Priya:** Then the controller shrinks to this:

```ruby
session = client.beta.sessions.create(
  agent: ENV.fetch("AGENT_ID"),
  environment_id: ENV.fetch("ENVIRONMENT_ID"),
  title: "Support request"
)
```

**Tom:** Yes. Those two variable names are our own choice for holding the stored IDs.

**Priya:** Who creates the agent, if the controller doesn't?

**Tom:** The recommended setup is to describe agents and environments in version-controlled files and sync them with `ant apply`. Think of two planes. The control plane is creating and updating those resources, and the `ant` CLI owns it. The data plane is running sessions with the stored ID, and our code owns it.

**Priya:** Is creating an agent from Ruby ever acceptable?

**Tom:** It is, when you must provision programmatically. In production that call still belongs in setup. If you write it, remember that the system prompt argument is `system_:` with a trailing underscore. The Ruby SDK names it that way to avoid shadowing `Kernel#system`, and it uses `send_(` for the same reason with `Kernel#send`.